**Signs that you have outgrown the sample**

Perhaps your agent will request a deploy twice, you plan to use a budget, or a different call will also wait for your client to respond. Each of those departs from the simple case that one Claude Managed Agents (beta) example was written around: exactly one `deploy` call, no budget, and nothing else waiting on the client. The example is the Python client in the async tools tutorial, which starts a slow custom tool in the background and sends the agent a message while the tool runs.